**Q: We run Claude Code on Bedrock. Can it use skills that come from an MCP server?**

It can, in beta, once an admin opts in. Claude Code 2.1.347 (December 14, 2026) added skills from MCP (Model Context Protocol) servers on Bedrock, Vertex, Foundry and other clouds. They work there only if an admin sets `disableDirectMcpSkills` to `false` in managed settings:

```json
{
  "disableDirectMcpSkills": false
}
```

One limit remains even with the setting in place: these skills aren't available in `claude -p`. If the skills don't show up, confirm that you're on 2.1.347 or later, that your admin has made this change, and that you aren't running through `claude -p`.